**Which details go in the account and holdings tables?**

An associate at a small wealth firm is sorting a prospective client's paperwork: a retirement account statement and two brokerage statements. He asks which details about each account belong in the first write-up and where the individual funds get listed.

The prospect summary template in the prospect-intake skill of Anthropic's Claude for Financial Advisors plugin splits this across two tables. Accounts in Scope records three things per account: its type (the template's example is a Traditional IRA), its custodian or provider, and its statement date.

```markdown
| Account Type | Custodian/Provider | Statement Date |
```

Holdings Snapshot pairs an account label with the tickers or fund names held in that account.

```markdown
| Account | Holdings |
```

His three statements therefore give three rows in the first table, and each account's funds sit beside its label in the second.